To keep a message outside the contribution terms of Anthropic's k12-teacher-skills project, a Contributor conspicuously marks it, or designates it in writing, as "Not a Contribution." Without that label, electronic, verbal, or written communication sent to Anthropic or its representatives falls within the defined channels, including mailing lists, source code control systems, and issue trackers run by or for Anthropic to discuss and improve its products. This is how the project's Individual Contributor License Agreement v2.2 defines the word "submitted".